**Q: I'm new to MCP security and don't want the full legal-style text. What's the core idea of SEP-1024 in a nutshell?**

Two things: ask first, and show everything. SEP-1024, a Model Context Protocol (MCP) proposal created on 2025-07-22, sets a best practice for MCP clients installing local servers. First, the client needs the user's explicit consent before it runs any command that installs a local server. Second, the client has to be completely transparent about which command it is going to run. Consent and visibility go together, so the user approves a command that they can actually read. Since SEP-1024 is a Final, historical record, confirm exact requirements in the current MCP specification.